**Custom paging and jump keys across Claude Code lists**

A custom key for jumping to the top or bottom of a list carries widely in current Claude Code: panels like `/mcp`, `/skills` and `/tasks` honor it, and so do most other lists. Those jumps are `select:first` and `select:last`. Custom paging keys, set with `select:pageUp` and `select:pageDown`, are honored in the list panels, whereas in most remaining lists you page with PageUp and PageDown.

```json
{
  "bindings": [
    {
      "context": "Select",
      "bindings": { "g": "select:first", "d": "select:pageDown" }
    }
  ]
}
```